A construction-scheduling planner and a trivia bot share one backend. The planner revises a dependency chain over many turns and benefits from its earlier reasoning. The bot's questions stand alone, so old reasoning only takes up room.

Thinking block clearing handles both cases. It is the `clear_thinking_20251015` strategy of context editing, in beta on the Claude API, and it manages `thinking` blocks from earlier assistant turns. A developer can keep more of those blocks to maintain reasoning continuity, or clear them more aggressively to save context space.

Each product lists the strategy under `edits` in `context_management`, sets the `keep` parameter to suit itself, and sends the beta header `context-management-2025-06-27`. The planner keeps more, and the trivia bot keeps less.

Prompt caching is affected as well. Kept thinking blocks preserve the cache, while clearing invalidates it at the point where the clearing occurs.